The built-in toolset of Claude Managed Agents, Anthropic's beta harness for running Claude as an autonomous agent, falls into four groups. Bash executes shell commands in the sandbox. File operations cover reading, writing, editing, globbing and grepping sandbox files. Web search and fetch look things up online and pull content from URLs. MCP servers link the agent to external tool providers. Because these come with the harness, a developer does not have to build a tool execution layer for them.